The keep-or-revert test for a Claude API cost lever, meaning a single change made to reduce spend, reads savings and accuracy together. A lever that lowers the bill but gives back accuracy does not count as an optimization. It is reverted, and the reason is written down. The test follows from the unit in which Claude API spend is optimized: cost per completed task, not cost per token. A failed attempt still bills its tokens, then the retry, then whatever the failure costs downstream.